A furniture restoration workshop's lead agent gives each piece to a helper agent. The helper for an oak dresser wrapped up, but its request to order varnish still waits for the owner's decision, and no closing result for it ever appeared.

When the Claude Managed Agents server closes a subagent's (helper's) tool call, the stream may show only the status of that subagent's thread. Tool-use events and thread status events both carry `session_thread_id`, and the Python reference custom tool loop (beta namespace, Python 3.11+, `anthropic` 2.19.0+) matches on it:

```python
case "session.thread_status_idle":
    if event.stop_reason.type != "requires_action":
        drop_thread(event.session_thread_id)
case "session.thread_status_terminated":
    drop_thread(event.session_thread_id)
```

```python
def drop_thread(thread_id: str) -> None:
    for call in list(calls.values()):
        if call.session_thread_id == thread_id:
            del calls[call.id]
```

`calls` holds pending tool-use events by ID. A thread that idles with `requires_action` keeps its calls. Any other idle reason, or termination, removes the varnish request.